Three extra pieces are required the first time a merchant agent built on anthropics/commerce-agents takes on a flow containing a `stage_*` tool: backend implementations of `apply_change` and `discard_change`, the guardrails, and the approval surface noted in the `## Commerce agent decision record` of `CLAUDE.md`. Those two change tools are among the six that all merchant agents carry, the others being `load_skill`, `save_memory`, `recall_memories` and `present_suggestions`. Together the six form the merchant agent's base tools.